After fixing a bug in the add-on that her company's support agents use, a developer wants to ship the corrected files and have agents receive them. She is unsure whether uploading is enough.

In the Claude API, she uses Create Plugin Version, which adds a version to an organization-owned Plugin by uploading the new version's files:

```
POST /v1/organizations/plugins/{plugin_id}/versions
```

The new version becomes the one served to members, with one exception: if the Plugin's served version has been pinned, it does not take over. Pinning happens when someone uses Update Plugin (`POST /v1/organizations/plugins/{plugin_id}`) to change which stored version is served, for example to roll back. After that, later uploads through this API are stored but no longer change what is served, and pinning cannot currently be undone. If her Plugin was never pinned, the upload alone delivers the fix.